Users of Ahmed's tutoring app complain that it "hangs" before anything appears on screen. His dashboard logs only how long each full reply takes, so it cannot show the pause that students notice.

The measure he lacks is time to first token (TTFT). A reference answer in the Claude Cookbook's retrieval augmented generation (RAG) guide, published July 2, 2024, described TTFT as a component of a model's overall latency. It measures specifically the time taken to generate the first token of a response, and it matters when evaluating model performance.

Since TTFT is one part of latency rather than a synonym for it, a total-time figure cannot stand in for it. Ahmed should record two numbers for his Claude requests: the wait until the first token, and the time for the whole response.